One date, two spellings: that is the detail to watch when typing the beta advisor tool's names in Go for the Claude API. Where the tool is declared, the digits run together, as in the union field `OfAdvisorTool20260301` and the struct `anthropic.BetaAdvisorTool20260301Param`. Where the beta is enabled, in the request's `Betas` slice, underscores split year, month and day, giving the constant `anthropic.AnthropicBetaAdvisorTool2026_03_01`.